For `each tool_use must have a single result`, the 400 error that the Claude Messages API returns when two results of one async tool call have no Claude response between them, the older result decides the repair. If it is a final result, drop the newer one, since a call accepts nothing after its final result. If it is a progress update, replace both with one block that holds the output of both and the newer result's `status`. A first running result as the older one has separate handling.